**Troubleshooting a New Agent on a Human-Agent Team**

These entries cover problems that a team of people and AI agents may meet early on. The fixes come from the practices in Claude Academy's course on building effective human-agent teams.

**Symptom: the agent acts as if yesterday's decision never happened.**
Check where the decision was made. If it was settled in a meeting or a direct message (DM) and nobody posted it, the agent has no access to it, and what isn't written down and accessible doesn't exist for an agent. Make the team's ways of working open and shared by default, and have someone post each such decision the same day.

**Symptom: nobody can say whether the agent's output is good enough.**
Find out whether the task came with a rubric, a description of what "passing" looks like. Every task given to an agent should have one. Checks that agents can use are what scale trust between humans and agents the most quickly.

**Symptom: teammates keep repeating the same explanation to the agent.**
Treat the second explanation as the trigger. Anything explained twice should become written instructions for the agent. Agent Skills are a fit here, since written skills let an agent reuse the team's ways of working.

**Symptom: the same process problems return week after week.**
Hold a retro, a look back at how the work went, at the end of every week. Humans and agents both share what is working and what requires adjustment.

**Symptom: a second agent joins and knows nothing of what the team learned.**
Ask the agents on the team to save what is shared at each weekly retro so that other agents can use it later.